A newly hired attorney wants to know what her company really stops a launch over and what it merely notes. The Risk calibration section of the practice profile, written by the cold-start interview of Anthropic's product-legal plugin (claude-for-legal repository), answers from past launch reviews. It defines what P0, a blocker, versus FYI means at that company, in three tables.

"Usually blocks" lists the pattern, why it blocks here and the resolution path; the template's example is children's data, resolved through full review and a parental consent flow. "Usually requires work but ships" lists the pattern, work required and typical timeline, for example new data collection needing a privacy impact assessment (PIA) in 1-2 days. "Usually FYI" lists the pattern, why it's fine here and a caveat, such as a vendor already on the approved list, unless it touches a new data category.